**Q: I want a fresh signing secret for one of our organization's webhook endpoints. Do I have to delete the endpoint and build it again in the Anthropic Python SDK?**

No, a dedicated method regenerates the secret for an existing endpoint. Call `client.beta.organization.webhooks.regenerate_signing_secret(webhook_endpoint_id)`, which belongs to the SDK's beta organization webhooks resource and takes only the endpoint's ID.

```python
# client is your Anthropic Python SDK client
secret = client.beta.organization.webhooks.regenerate_signing_secret(
    webhook_endpoint_id
)
```

The request is POST /v1/organizations/webhooks/{webhook_endpoint_id}/regenerate_signing_secret. Its return type is `BetaOrganizationWebhookEndpointSigningSecret`, which is distinct from the `BetaOrganizationWebhookEndpoint` that `retrieve` and `update` return for the webhook endpoint itself.